Devon's incident-triage agent reads log file after log file through the Claude API. The conversation itself is short, yet the context window fills with log output that the agent finished with many turns ago.

Tool-result clearing targets this bloat. It operates on tool results in the current context window, dropping old ones while keeping the record that each call happened. Cleared results are gone from context, so the agent must re-fetch one if it needs it again. Logs suit that trade because they can be read a second time.

Here is the clearing edit in Python, with betas and demonstration values from a Claude Cookbook run that also used compaction:

```python
betas = ["context-management-2025-06-27", "compact-2026-01-12"]
context_management = {
    "edits": [
        {
            "type": "clear_tool_uses_20250919",
            "trigger": {"type": "input_tokens", "value": 200_000},
            "keep": {"type": "tool_uses", "value": 6},
            "clear_at_least": {"type": "input_tokens", "value": 30_000},
        },
    ],
}
```